**Questions and answers: results from the Box Agent's use of the Skills API**

These answers come from Anthropic's case study on Box, which added document creation to its Box Agent through the Claude Skills API.

*How long did the project take?*
About a month passed between concept and a customer-facing capability. Choosing the API over in-house document generation saved months of development, and Box put the freed time into making the agent useful inside the enterprise.

*How did the agent do on a contract?*
Someone on Box's internal team tested it on a real contract, requesting redlines, meaning visible edits, for a switch of governing jurisdiction from New York to California. The full document came back in 2 minutes, compared with an afternoon of manual review. Darryl Sladden, Staff Product Manager for AI at Box, said: "It was smart enough to change not only the state, but the city and all the additional clauses that talked about court."

*What happens with a financial request?*
If a user asks for a slide summarizing a company's financial position, the agent looks through that user's Box folders, locates the previous quarterly report and recent monthly updates, and extracts the relevant figures. It returns a formatted draft slide to which the team can add insights. If the user then wants the same output as a spreadsheet, the agent reuses what it has already found.

*What did Box conclude?*
The principle was to rely on pre-built skills for expertise that is general and already trained in, and to build your own where the knowledge belongs to you. "The trajectory of AI is really what we're betting on for this," Sladden said. He advised judging each capability by how it will be in six months as well as by how it is now.